**Shouldn't Programmatic Tool Calling always mean fewer API calls?**

*I thought cutting round trips was the whole point, so more requests would mean something is broken, right?*

Not necessarily. Programmatic Tool Calling (PTC) lets Claude write code that invokes tools inside the code execution environment, avoiding a trip through the model for each tool invocation. Even so, the Claude Cookbook's PTC tutorial (November 24, 2025, run with `claude-sonnet-4-6`) notes that PTC may require more API calls than traditional tool calling in its team expense example. The reason it gives is that Claude wrote more structured, sequential code with PTC. For instance, fetching the expenses was one step and checking the budgets was a separate step. A higher call count in that example reflects how the work was divided into stages.